Phase 3 of Anthropic's legal adoption roadmap is Scale. Plugins and skills that worked during the Claude pilot are rolled out to more teams across the legal department or firm through admin-managed plugin marketplaces. New hires start on day one with already-encoded workflows. The roadmap also recommends aligning as a team on an intentional governance framework, with an understanding of how skills are quality-controlled, tested before being rolled out, and maintained after deployment so they stay up to date and functional.